**Forking a conversation that contains thinking**

A developer can branch a Claude Sonnet 5.6 conversation, or resend it in a fresh request, and keep its thinking valid as long as the content ahead of each block is the same. The Claude API doesn't consider which session, ID, or user the request belongs to, nor what was sent last time. Its reference point is the record written into each block's `signature` at the moment the block was produced. Models with preserved thinking apply this content-only test under the name prefix check.